**Hebbia and Matrix: an introduction**

Hebbia is an AI platform that makes research and diligence software for professionals in institutional finance. A "Working at the frontier" article on claude.com, dated July 13, 2026, reports that its customers include more than a third of the top 50 asset managers, along with tier-1 investment banks and law firms.

The company's Matrix product answers a particular problem. Finance already models structured, quantitative data well, but the information that gives a customer an edge usually sits in unstructured, proprietary documents, and those have been harder to analyze at scale. Hebbia built Matrix to make this qualitative work systematic. One typical job is a data room of thousands of documents, where the task is to find the relevant signal, cite it and draft each section of an investment memo. Another is a credit deal, where the full covenant package, covering both financial terms and operating restrictions, has to be extracted from the credit agreement, amendments and side letters.

Matrix starts from a request in plain language. Hebbia's meta-prompting converts that request into prompts, and Claude carries out each step of the analysis across hundreds of documents. Every answer is placed in its own cell on a grid, an arrangement that gives transparency, traceability and steerability.

Accuracy at that scale is the responsibility of Hebbia's applied AI research team, which Adithya Ramanathan leads. The team puts every new model through a finance-specific benchmark, head to head against the model it would replace. The benchmark is hard on purpose, and the team widens what it measures with each release so that it keeps pace as models improve.